**Incident review: an old chat service pointed at Claude Sonnet 5.5**

*What happened.* A recipe assistant was built for a Claude model that predates Claude Opus 4.7. An engineer changed the model ID to `claude-sonnet-5-5` and left everything else alone. Requests began failing with 400 errors.

*First cause: sampling parameters.* The service sent `top_p` on every call. Claude Sonnet 5.5 rejects requests that set `top_p`, and it treats `temperature` and `top_k` the same way. Swapping one for another would not have helped, so the engineer removed the field.

*Second cause: the thinking type.* For quick replies the service sent `"disabled"` as the thinking type, which also draws a 400 from Claude Sonnet 5.5. Adaptive thinking is on by default for this model. The way to skip up-front thinking is the lowest setting, sent with effort at `high` or lower:

```
thinking: {type: "between_tools"}
```

*Found during cleanup: the depth control.* Meal-planning requests had been tuned with `budget_tokens`, the manual control of extended thinking on earlier models. Claude Sonnet 5.5 uses adaptive thinking, in which the model chooses how much to think and the effort parameter steers it. The team picked one effort level for quick replies and another for meal plans, since effort trades thinking depth against latency and cost.

*Found during cleanup: token estimates.* A helper assumed 750k words per 1M tokens, the approximate ratio for models before the current tokenizer. That tokenizer arrived with Claude Opus 4.7 and fits about 555k words, or 2.5M Unicode characters, into 1M tokens. The helper was undercounting, and the ratio was corrected.